Several credentials can be available to the Anthropic CLI (`ant`) at once, such as an exported API key, an exported auth token and a saved login profile, and only the first match in the precedence order is used for a Claude API call. When a call behaves as if it ran under the wrong identity or in the wrong workspace, you need to see the winner. Running `ant auth status` reveals the credential source that took effect along with the active workspace. Read its output directly, because its exit code is not meant as a health signal for automation.